**Inherited a service that embeds text with a key from the Voyage AI platform, not MongoDB Atlas. Every current example points at Atlas. Where do I start?**

Start with MongoDB's migration guide, [Migrate your applications to use the Atlas Embedding and Reranking API](https://www.mongodb.com/docs/voyageai/tutorials/migrate-to-atlas/). It's the reference for developers in your position, whose API key came from the Voyage AI platform.

The Atlas examples that you're seeing assume a model API key, created in an Atlas project under **AI Model APIs**. Those keys work with `ai.mongodb.com`, apart from keys scoped to a geography, which use that geography's endpoint. If the service is written in Python, note that an Atlas key needs `voyageai` 0.3.7 or later. Voyage AI's TypeScript client needs its `environment` option set to `https://ai.mongodb.com/v1`.